**`.claude/approvals.yml`: the Claude Approvals policy file**

`.claude/approvals.yml` is the path where Claude Approvals, the GitHub check that reports who still has to approve a pull request, looks for a repository's policy file. The file belongs in the repository's root, on the default branch, and must include this line:

```yaml
version: 1
```

If the file isn't there, no **Claude Approvals** check appears. When the file has merged and nothing has happened on a pull request since then, push a commit to that pull request.